**A customer sent a second message before Claude answered, so my array now runs user, one-turn system note, user. The note is cleared anyway, so why the 400?**

Clearing changes what the model receives, not where the message may sit. In the Claude Messages API, a turn-scoped system message (`clear_at: "next_user_message"`, beta header `mid-conversation-system-clear-at-2026-08-21`) stops rendering once a later user message exists, but it still follows the placement rules for system messages that carry content. One of those rules is that it must precede an `assistant` turn or end the array.

A `user` message directly after it returns a 400 error whether the note is cleared or not, so an `assistant` turn has to come between the note and the customer's next message.